A bicycle manufacturer describes each assembly as a list of parts, any of which may itself be an assembly. The costing tool built on that description worked for months, then broke the day the developer opened it up to Claude's scripts.

The cause is a schema limit in programmatic tool calling, the Claude Platform feature that lets Claude's code call tools from a code execution container (`code_execution_20260120` or later, on models such as `claude-opus-5-6`). A custom tool can't be enabled for it when its `input_schema` has a recursive `$ref`, meaning a reference cycle such as a schema pointing back at itself. Adding a code execution version to that tool's `allowed_callers` makes the request fail with a `400 invalid_request_error`, and the message includes `Circular $ref detected`.

Direct tool calling accepts the identical schema, which is why nothing failed earlier. The developer can keep the tool direct-only or remove the cycle.